A person who wants Claude to look up Medicare Part B coverage policies on their own account starts in Settings and opens Connectors. The entry to look for is named "CMS Coverage", and clicking "Connect" completes the setup. This is the individual user's route to the CMS Coverage connector; organization Owners on Team and Enterprise plans have a different one, which begins at Admin settings > Connectors.